**Q: If someone has two custom roles with different model lists and effort caps, the stricter role wins, correct?**

It works the other way on Claude Enterprise plans. Across a member's custom roles, model access is additive, so the member can use any model that one of their roles grants. Effort limits take the highest cap that any role allows. The restriction that does win is the organization-level model setting, which acts as the ceiling: a role can't grant a model that's disabled at the organization level. Haiku models are the exception to these controls, since they are always available and can't be disabled.